Tracking a legal hold on a matter means knowing whether it went out, on what date, what it covers, which people it names, and when it was last refreshed, is next due for refresh, or was released. Anthropic's litigation-legal plugin in the claude-for-legal repository stores these as `issued`, `issued_date`, `scope`, `custodians`, `last_refresh`, `next_refresh` and `released`. Custodians are kept as a list of names, as in this sample line:

```yaml
    custodians: ["Jane Smith", "R. Chen", "T. Patel"]
```

All seven belong to the `legal_hold` block of the row that the `/matter-intake` skill appends to the `_log.yaml` matter log.